During a lunch conversation, a junior developer on a publisher's crossword-hint app quotes last month's Claude spending for the cookbook division. His lead is puzzled, since his IAM policies on Claude Platform on AWS mention only the crossword workspace and include nothing about costs.

He read the figure in the Claude Console, which his `AssumeConsole` permission lets him open. A Claude Console session covers the whole organization rather than one workspace, and some of its pages bypass IAM action checks. On those pages, a principal with either Claude Console role, Admin or Developer, can see the entire organization's usage, cost and rate limits, whatever its IAM policies allow.

Tighter workspace statements or a move to the Developer role would leave that view in place. If the lead wants him limited to crossword work, she removes `aws-external-anthropic:AssumeConsole` and keeps his route-mapped actions, such as `CreateInference`.